**Taking a bucket record out of the Claude Console**

An admin no longer wants a Google Cloud Storage bucket connected for customer-owned storage in Enterprise Frontier Safeguards, currently in beta. The Claude Console calls Anthropic's record of that bucket a storage destination, and one showing **Ready** or **Needs setup** can be removed. Doing so keeps both the bucket and Anthropic's grants in the admin's project. The control is in the destination's row menu under **Storage destinations**, labeled **Delete**.